Newest first is the order in which a Claude Console organization receives its spend limits from the Claude API, and a read-only `usage_tier` limit appears among them if the organization has one. A Console organization that wants this listing asks its Anthropic account team for access, since the capability is in an early access preview. The endpoint that produces the list is `GET /v1/organizations/spend_limits`, named List Spend Limits. It is in beta and requires the header `anthropic-beta: spend-limit-reads-2026-09-26`.